**Pull request: let Claude's code call `query_database` (Python SDK, Claude API)**

*Summary.* This change turns on programmatic tool calling, the feature in which Claude writes code that invokes our tools from inside a code execution container.

*What changed.* The `tools` array now holds two entries. The first is the code execution tool; `code_execution_20260120` is the earliest version that works for this feature. The second is our custom tool, which keeps its `name`, `description` and `input_schema` and gains an `allowed_callers` list.

```python
response = client.messages.create(
    model="claude-opus-5-6",
    max_tokens=4096,
    messages=[{"role": "user", "content": "Which region had the highest revenue?"}],
    tools=[
        {"type": "code_execution_20260120", "name": "code_execution"},
        {
            "name": "query_database",
            "description": "Execute a SQL query against the sales database. Returns a list of rows as JSON objects.",
            "input_schema": {
                "type": "object",
                "properties": {
                    "sql": {"type": "string", "description": "SQL query to execute"}
                },
                "required": ["sql"],
            },
            "allowed_callers": ["code_execution_20260120"],
        },
    ],
)
```

*Notes for reviewers.*

- `allowed_callers` is the switch that makes `query_database` callable from within code execution. Omitting the field gives the default, `["direct"]`, under which Claude is guided to call the tool directly. The field is guidance and not a security boundary, so the handler for direct calls stays in place.
- Please do not substitute Claude Haiku 4.5 for the model. It accepts the `code_execution_20260120` tool version and later ones, yet it has no support for programmatic tool calling. If we want a Haiku model, `claude-haiku-5-5` supports the feature.
- Data handling follows from the container. The feature is built on code execution containers, where data is retained for up to 30 days, and it is not eligible for zero data retention (ZDR).